`order` sets the sort direction, `asc` or `desc`, on the Claude API's `GET /v1/organizations/analytics/connectors` (Claude Enterprise plan, `read:analytics` scope). It applies to the field in `order_by`, or to the default sort field, `connector_name`, when `order_by` is omitted. The default is `asc` for the endpoint's sort column and `desc` when `order_by` names a metric, producing a top-N ranking. Without `order_by`, it returns 400 if the request has `group_by[]` or a `product`, `rbac_group_id` or `user_id` filter.

```
GET /v1/organizations/analytics/connectors?date=2026-06-10&order_by=distinct_user_count&order=asc
```